**`claude respawn`**

`claude respawn` restarts Claude Code background sessions from the shell. Given a short ID, it restarts that one session whether it's running or stopped, and a session with a saved conversation resumes that conversation. Given `--all`, it restarts the running sessions. One use for either form is picking up an updated Claude Code binary.

```bash
claude respawn <id>
claude respawn --all
```